A policy researcher faces a blank page. She knows a good briefing when she reads one, and now she has to write instructions that let an automated reviewer judge her agent's cited briefings.

Outcomes in Claude Managed Agents (beta `managed-agents-2026-04-01`) calls those instructions a rubric, read by a grader agent. The Claude Cookbook research-brief rubric offers a three-part layout she can adapt:

1. **Coverage checklist.** Each topic gets a measurable bar. For demand charges, that is "a $/kW figure or a % of operating cost."
2. **Citation check.** For every `[n]` entry in the Sources list, the grader tests whether the URL is live, whether the quote is verbatim, and whether it supports the claim.
3. **Output format.** The grader writes a score line, then one short bullet per failure.

She passes the finished text in the `rubric` field of a `user.define_outcome` event.